**Design note: administrative controls that reach Claude for Word on Enterprise plans**

Claude for Word is the Claude add-in for Microsoft Word. Some organization-level controls cover it and others do not, so each one needs checking separately.

*Audit logs: not covered.* Activity in Claude for Word does not appear in Enterprise audit logs.

*Compliance API: covered.* The Compliance API is a separate feature from audit logs. For an Enterprise organization that has it enabled, Claude for Word sessions are included. No extra setup is needed, and the organization's existing Compliance Access Keys apply unchanged.

*Custom data retention: not inherited.* Any custom retention settings the organization has configured do not carry over to Claude for Word. The add-in's inputs and outputs are removed from the backend within 30 days of receipt or generation, with the exceptions listed in Anthropic's privacy article "How long do you store my organization's data?". Deleted data remains cached for a number of hours afterward, which lets users access context in recently closed documents.

*Sensitivity label blocking: available on Enterprise.* An organization can block Microsoft Purview sensitivity labels in Claude. Once blocking is on, three outcomes follow. A document with a blocked label is one Claude does not work with. An attached file with a blocked label is not uploaded. A document whose label Claude is unable to read is treated the same way as a blocked document, and Claude does not work with it.

In short, session visibility comes through the Compliance API, document-level exclusion comes through label blocking, and neither audit logs nor custom retention settings extend to this add-in.